A general counsel is dividing three state agency pages among her staff and wants to know what each one actually publishes before she assigns them.

The source catalog for the reg-feed-watcher skill, in Anthropic's claude-for-legal regulatory-legal plugin, has a "Covers" column that answers this (URLs verified as of May 2026). The New York Department of Financial Services (NYDFS) page at `https://www.dfs.ny.gov/reports_and_publications/press_releases` covers enforcement, regulations and cybersecurity (Part 500). The Virginia Attorney General's page at `https://www.oag.state.va.us/media-center/news-releases` covers press releases and VCDPA oversight. The Colorado Attorney General's page at `https://coag.gov/press-releases/` covers press releases and Colorado Privacy Act rulemaking, which the catalog notes is also published via the SOS.

All three are HTML pages with no public RSS located, so her staff would configure them as "manual" or use web-page change detection.